A knitting-pattern marketplace has two self-hosted Managed Agents servers, and neither console offers a way to review risky sessions of its pattern-grading agents. The feature in question is risk detection, and the two servers lack it for different reasons.

The older server runs a release that doesn't include risk detection. Its fix is an upgrade to a release that does.

The newer server has the feature, but its settings file sets `risk_detection.serve` to `false`. The developer removes that setting from the file and applies the change. Since this server runs on Docker Compose, she also opens `.env`. If a line there sets `CMA_RISK_DETECTION__SERVE`, she deletes the line and then follows the Docker Compose restart step.